**Q: I'm new to LlamaIndex. When I build a `MultiModalLLMCompletionProgram` around Anthropic's model, where do I say what shape the answer should have?**

Use the `output_cls` argument of `MultiModalLLMCompletionProgram.from_defaults`. It takes a Pydantic class, and the answer gets parsed into that class. The Claude Cookbook's LlamaIndex multi-modal notebook (Python, March 8, 2024) passes `output_cls=TickerList`, defined like this:

```python
from pydantic import BaseModel

class TickerInfo(BaseModel):
    """List of ticker info."""
    direction: str
    ticker: str
    company: str
    shares_traded: int
    percent_of_total_etf: float

class TickerList(BaseModel):
    """List of stock tickers."""
    fund: str
    tickers: list[TickerInfo]
```

Notice that the model is nested: `TickerList` holds a `fund` string and a list of `TickerInfo` objects, one for each trade read from the image.